Before a Claude Code slash command is released to a marketplace, its author should confirm that it runs on macOS, on Linux and on Windows (WSL), that every argument has been tested, that error cases are handled and that edge cases are covered. Those six checks form the Functionality category, one of five; the other four are User Experience, Distribution, Quality and Support. Together they make up the pre-release checklist in the marketplace-considerations reference of the command-development skill, which ships in Anthropic's plugin-dev plugin.